Newer usually means better, reasons a developer at an event-ticketing firm, whose app writes venue guides with Claude. A fresh setup run has produced a second profile, and he drafts a change that swaps the long-standing ID for the new one.

The change should be dropped. The older profile already has approval for the whole application under Enterprise Frontier Safeguards (EFS) on Claude Platform. This path, for a platform that answers No about its end users and holds the key and bucket, calls for one user profile that is approved for the whole application. A profile with that approval stays in use even when setup creates another.

So the `anthropic-user-profile-id` header keeps carrying the approved profile's ID on every request, sent through the workspace with EFS on. As before, that profile is used only with the key and bucket that the firm holds.